# How to use a different Claude API credential for some of your calls (Go v2, C# v13)

Suppose a client authenticates with an API key, while one job has to use an authentication token. In the Anthropic SDK versions for API version `2026-10-21`, the method depends on the language and the kind of client.

## Go SDK v2: pass the credential on the request

A credential option given to a single call replaces the client's credential for that call.

```go
client := anthropic.NewClient(option.WithAPIKey(apiKey))

client.Messages.New(ctx, params, option.WithAuthToken(token))
```

If `option.WithHeaderDel("X-Api-Key")` still sits beside `option.WithAuthToken`, delete it, because the token already displaces the key.

## C# SDK v13: copy the client with `WithOptions`

1. Call `WithOptions` on the existing `AnthropicClient`.
2. Set `AuthToken = token` in the modifier. It replaces whatever kind of credential the client held, so an accompanying `ApiKey = null` is unnecessary.
3. Send the job's requests through the copy.

A modifier that passes no credential leaves authentication alone. The copy carries over the client's credential, `BaseUrl` and `ExtraHeaders`, and this holds even if the modifier returns new `ClientOptions`.

## C# cloud platform clients: build again

The C# steps above don't work for the Bedrock, Bedrock Mantle, Foundry, Google Cloud and AWS clients or for `AnthropicVertexClient`. Each one determines how to authenticate when it is built and keeps those credentials, and most use the `Authorization` header for it. Their package releases that depend on v13 ignore `ApiKey` and `AuthToken` values supplied through `WithOptions`. For a second key with `AnthropicAwsClient`, construct another client and put the key in the `ApiKey` of its `AwsClientOptions`.